A data engineer at a university lab receives a file called `ca-cert.pem` from the network group. The lab's internal systems use certificates signed by the university's own issuer, and she needs Claude Code to accept them.

That issuer is a custom Certificate Authority (CA), and Claude Code can be told to trust it directly through the environment variable `NODE_EXTRA_CA_CERTS`. The value is the path to the CA certificate file:

```bash
export NODE_EXTRA_CA_CERTS=/path/to/ca-cert.pem
```

She replaces the placeholder with the real location of her file and runs the export before starting Claude Code. The order matters, because variables exported in the shell are read once at startup, and a session that is already running doesn't pick up later changes to the shell environment.